An e-commerce founder who answers support email herself has written a dozen help pages over two years. Some have no summary, some link nowhere, and none show when they were last touched. She wants a checklist that applies to all of them.

The `/kb-article` skill in Anthropic's customer-support plugin supplies one, naming five elements that every knowledge base article should include. The title should be clear and searchable and describe the outcome or problem, not internal jargon. The overview is 1-2 sentences explaining what the article covers and who it's for. The body is structured content appropriate to the article type, such as how-to or troubleshooting. Related articles are links to relevant companion content. Metadata consists of category, tags, audience, and last updated date. She can check her older pages against these five, and the skill directs Claude to the same structure when drafting new ones.